# Test plan for a local session transcript client

These cases exercise a client of the Compliance API messages endpoint for local sessions, `GET /v1/compliance/apps/sessions/local/{session_id}/messages`. Local sessions run on users' machines. The endpoint serves Claude Enterprise organizations only, with some product coverage in beta. Mock each response and assert the behavior.

| # | Mocked response | The client must |
| --- | --- | --- |
| 1 | 429 with `error.details.error_code` of `transcript_read_server_busy` | Wait the seconds in `retry-after`, then resend the identical request with the same `page`. It must not log an organization rate-limit violation. |
| 2 | 400 saying the page is too large to read, on an `order=desc` request | Not repeat the request. Restart oldest first without `order` or `page`, using a timeout of at least 5 minutes. |
| 3 | The same 400 on an oldest-first page | Surface it without retrying, since the fallback can hit this error too. |
| 4 | 404 Not Found | Avoid naming one cause. All calls may have aged past retention, the key may be unable to read that organization, the session may not exist, or zero data retention may be in effect. |
| 5 | 400 for a malformed session ID | Report a bad ID, separately from case 4. |
| 6 | 503 caused by an unusable customer-managed encryption key | Handle the status itself, because this case does not arrive as a `not_captured` message. |
| 7 | `provenance.reason` of `cmek_key_revoked` | Parse it. The reason is reserved and not currently returned, but forward compatibility requires handling it. |
| 8 | `provenance.reason` of `not_captured` | Avoid stating that nothing was stored, because content withheld under Anthropic's data-handling policies gets this reason too. |
| 9 | An unrecognized `provenance` type or reason | Keep the record as present but unavailable or unverified, and continue. |

The `provenance` field in cases 7 to 9 describes how a message's content was captured.